**Q: I've got contract extraction working the way I like in Claude Cowork. Are plugin skills fixed, or can I lock in my version and give it to the team?**

They aren't fixed. A plugin skill is a starting point that you can customize, and you can also save a finished task as your own skill. Try:

```
Make what we've done in this task so far into a skill, or edit the /journal-entry skill with my feedback.
```

Here `/journal-entry` is the Finance plugin's journal entry skill. Your customized contract-to-ledger skill carries your ASC 606 field list, policy memo and definition of a standard deal. Share it, and every revenue accountant runs the same extraction, with exceptions landing in one list.